Nadia administers machines for a mobile app agency. She limited Claude Code to Anthropic's own service and assumed this also meant staff could sign in only with the agency's organization. Then she saw a contractor working happily with a personal account.

In the managed setting `allowedProviders` (Claude Code v2.1.285 or later), the entry `"anthropic"` names a service rather than an account. It means the Anthropic API on Anthropic's own host, reached through a claude.ai sign-in, a Console sign-in or an API key.

```json
{
  "allowedProviders": ["anthropic"]
}
```

To restrict the sign-in too, Nadia pairs this list with `forceLoginMethod`, which forces a login method, or `forceLoginOrgUUID`, which forces an organization. Before doing so she should check how her developers authenticate, since those two keys block `ANTHROPIC_API_KEY`, `ANTHROPIC_AUTH_TOKEN` and `apiKeyHelper` credentials.